A geography teacher is planning a class project on how Claude usage looks from place to place. Some pupils will study a whole country, some a smaller area within one, and a third group will set regions side by side. She needs to know which tool fits which group.

The Anthropic Economic Index plugin for Claude has five geographic tools. They query the Anthropic Economic Index, a public dataset measured from Claude conversations.

For countries, the tools are `econ_index_list_countries` and `econ_index_get_usage_by_country`. Subregions have a matching pair, `econ_index_list_subregions` and `econ_index_get_usage_by_subregion`. Regional comparisons use `econ_index_compare_regions`.

The country group therefore relies on the first pair, the group studying smaller areas on the second pair, and the comparison group on `econ_index_compare_regions`. The plugin is read-only and is added from the Claude marketplace on claude.com.